**Q: Opus 5.5 vs Fable 5.1, default settings, coding tasks. How big is the cost gap?**

About five to one. On Anthropic's SWE-bench Pro subset, Claude Opus 5.5 at its default effort (`medium`) cost $0.22 USD per solved task, and Claude Fable 5.1 at its default (`high`) cost $1.19 USD. The scores matched inside run-to-run noise: 92.8% for Opus 5.5 and 92.3% for Fable 5.1, the latter from a single run.

One caveat limits what this shows. Both models largely saturate that subset, so it leaves little room to separate them. The subset's scores are also not comparable to the public leaderboard. Price both models per completed task on your own traffic before deciding.